Two colleagues at a logistics company need to read the same access rule. Marisol is investigating at her laptop, and Dev is building an automated job. Both know they need an admin-level token and are asking where it comes from.

They are calling the Claude API's Get Federation Rule endpoint, `GET /v1/organizations/federation_rules/{federation_rule_id}`, which needs an OAuth access token with the `org:admin` scope. There are two ways to obtain one. The first is a login command, which Marisol runs in her terminal:

```bash
ant auth login --scope org:admin
```

The second is a workload identity federation rule, an authorization rule that binds an external OIDC identity to Anthropic and mints an OAuth access token when its match conditions are evaluated. Dev takes that route for his job. An Admin API key is no substitute for either route, because this endpoint does not accept one.